**Reference Sheet: Tools in the Railway Connector**

The Railway connector in the Claude marketplace gives Claude 16 tools for working with a user's Railway workspaces. The groupings below follow the tool names and the capabilities that the marketplace listing describes.

| Group | Tools | Count |
|---|---|---|
| Projects, deployment and publishing | `create-project`, `create-deployment`, `accept-deploy`, `redeploy`, `deploy-artifact` | 5 |
| Feature flags | `list-feature-flags`, `get-feature-flag`, `set-feature-flag`, `delete-feature-flag` | 4 |
| Listing, status and logs | `list-projects`, `list-services`, `list-deployments`, `get-status`, `get-logs` | 5 |
| Other tools | `railway-agent`, `whoami` | 2 |

**Projects and deployment.** The listing says that Claude can start new projects, deploy services and redeploy them. The code for a deployed service comes from GitHub repositories that the user has connected.

**Publishing artifacts.** An artifact here is a self-contained piece of work, and the listing's examples are a static page, a React component and a diagram. According to the listing, Claude can publish such an artifact to a public URL in seconds by way of Railway Functions.

**Feature flags.** Managing feature flags is one of the actions that Claude can take through the connector, and a quarter of the tools are devoted to it. Each of the four has "feature-flag" in its name, and their verbs are list, get, set and delete. Only `list-feature-flags` uses the plural form.